`permission: "unknown"` in a List Connector RBAC Roles response calls for two steps. First, read the same page again. Second, if the role still shows `unknown`, list its permissions with the List RBAC Role Permissions endpoint, which needs one of its own scopes, for example `read:org_audit`. The value means that the role's access was not determined. List Connector RBAC Roles belongs to the beta Claude Connectors API for Claude Enterprise organizations.